**When an MCP Standards Track proposal skips conformance tests**

A proposal that only clarifies wording about existing Model Context Protocol (MCP) behavior gives a conformant peer nothing new to detect. The same goes for a schema annotation that leaves validation and runtime behavior untouched, and for security advice about hardening an implementation that sets no wire-level requirement. Even on the Standards Track, such proposals count as having no observable protocol behavior, the category that SEP-2484 (created 2026-03-27) exempts from needing a conformance scenario.